The Rivet SDK runbook in the Zoom plugin of `anthropics/knowledge-work-plugins` sets out a five-step lifecycle order for a `@zoom/rivet` app, under the heading "Confirm Lifecycle Order":

1. Instantiate the module client or clients with auth/receiver options.
2. Register webhook listeners before traffic.
3. Start the client server or servers and note the port for each module.
4. Expose `/zoom/events` for each active receiver endpoint.
5. Execute API calls through `client.endpoints.*`.